**Q: Where do I pick which Claude model answers when calling from Go?**

You pick it in the request, through the `Model` field of `anthropic.MessageNewParams`, the struct passed to `client.Messages.New`. The Anthropic SDK for Go lets you fill that field with a constant from the `anthropic` package, for example `anthropic.ModelClaudeOpus5_6`:

```go
message, err := client.Messages.New(context.TODO(), anthropic.MessageNewParams{
	MaxTokens: 1024,
	Messages: []anthropic.MessageParam{
		anthropic.NewUserMessage(anthropic.NewTextBlock("What is a quaternion?")),
	},
	Model: anthropic.ModelClaudeOpus5_6,
})
```

The constant's name ends in `5_6`, with an underscore between the digits. It belongs to the same `anthropic` package that you import from `github.com/anthropics/anthropic-sdk-go/v2`, so no extra import is needed for it.